**Two whole screens of the KMS wizard are supposed to stay blank for a Claude key? That feels like I'm skipping the part that grants access.**

Access is granted, just on a later screen. For a Claude customer-managed encryption key (CMEK) in AWS KMS, every permission comes from the key policy you paste at the **Edit key policy** step, where it replaces the wizard's entire policy.

That policy gives your AWS account full admin control through `kms:*`, so no key administrators are needed. It also gives Anthropic's role, `arn:aws:iam::915198916910:role/anthropic-cmek-client-us`, the `kms:Encrypt`, `kms:Decrypt` and `kms:DescribeKey` actions, so no key users are needed and **Other AWS accounts** stays empty. Click **Next** through both permission screens without selecting anything.